# Code Review: A Script That Exports RBAC Group Members

A teammate at a Claude Enterprise organization, the only kind with access to the RBAC Groups API, submitted this call to the Claude API's List RBAC Group Members endpoint:

```bash
curl https://api.anthropic.com/v1/organizations/rbac_groups/user_01WxYzAbCdEfGhJkMnPqRsTu/members \
    -H "Authorization: Bearer $ANTHROPIC_API_KEY"
```

**Comment 1: the ID in the path looks like a user ID.** Sample responses show user IDs with the `user_` prefix, as in `user_01WxYzAbCdEfGhJkMnPqRsTu`, and group IDs with the `rbac_group_` prefix, as in `rbac_group_012rppKaSVsmTo6NqRDXQXNF`. The path needs the group's ID.

**Comment 2: authentication is fine.** Passing the API key as a Bearer token in the `Authorization` header matches the standard curl form of this request.

**Comment 3: the version header is absent.** That is allowed, because `anthropic-version` is an optional string header here. The reference request does send it, with `2026-10-21`.

**Comment 4: only the first page is fetched.** To continue, the script should set the optional `page` query parameter, a string, to the `next_page` token returned by the previous call.

The revised first request reads:

```bash
curl https://api.anthropic.com/v1/organizations/rbac_groups/$RBAC_GROUP_ID/members \
    -H 'anthropic-version: 2026-10-21' \
    -H "Authorization: Bearer $ANTHROPIC_API_KEY"
```

Here `RBAC_GROUP_ID` holds the `rbac_group_` value, and follow-up requests add `page` with the saved token.